**I assumed Anthropic would replay existing bans to my webhook once Claude user profile events get switched on. True?**

No, there's no backfill. `user_profile.enforcement_action_opened` is triggered when Anthropic opens an enforcement action, meaning a restriction or a ban, on a user profile. You get no such event for an action that opened before Anthropic turned on event delivery for your organization, and none for one that opened before you registered your endpoint.

Those earlier actions aren't hidden from you. Each still appears on its profile, so reading the profiles is how you learn about them.

This event belongs to organization webhooks, in beta on the Claude API. Its delivery isn't live, so Anthropic isn't sending it now.